Suppose a host runs a self-hosted Claude Code runner, limits login to a single organization, and needs its sessions' `claude -p` commands to use `--nested-model-access`. The administrator keeps the organization restriction and adds one Boolean key to `managed-settings.json`:

```json
{
  "forceLoginOrgUUID": "xxxxxxxx-xxxx-xxxx-xxxx-xxxxxxxxxxxx",
  "allowNestedModelAccessUnderForceLogin": true
}
```

That added key, `allowNestedModelAccessUnderForceLogin`, needs Claude Code v2.1.327 or later. With it set to `true`, `forceLoginOrgUUID` stops acting as a security boundary, which is why machines that aren't runner hosts shouldn't receive this configuration.